An agent's configuration can be read from the response that comes back when it is created on the Claude API. In the sample 200 response, the labels are in `name` and `description`, the prompt is in `system`, and the other fields include `metadata`, `model`, `multiagent`, `tools`, `skills` and `mcp_servers`. The value `{"type": "service_account"}` appears under `execution_identity`. All of these belong to the agent object from Create Agent, the `POST /v1/agents` endpoint in the Managed Agents beta.